**Vault permissions by workspace role**

A vault, the credential store of Claude Managed Agents (beta), belongs to an API workspace. Three actions are open to anyone whose role in that workspace is developer or higher: creating vaults, reading them and attaching them. The read action is limited to metadata. Secrets are write-only, so a value such as a credential's `secret_value` can be put in but is not returned on a read.